**One endpoint and its two data handling terms: `/v1/messages`**

Claude Platform's Messages API gives a developer direct prompting access to Claude models: the application sends a list of messages and receives a generated reply. Anthropic publishes data handling terms for this API, and those terms name their scope precisely. A single endpoint is listed as applicable, `/v1/messages`.

Two terms attach to that endpoint.

The first is zero data retention, abbreviated ZDR. Its status reads "Eligible (restrictions apply to Covered Models)", and it comes with a short description of what qualifies: standard API calls for generating Claude responses. An ordinary request that asks Claude for a reply is such a call. The parenthesis is part of the status. Covered Models is Anthropic's name for the models to which restrictions apply, so ZDR eligibility cannot be described as unconditional.

The second is HIPAA, the US law on health information. Its status is the single word "Eligible", with no parenthesis and no further detail. The practical consequence is that a developer whose application must be HIPAA ready can choose the Messages API as its foundation.

| Term | Status for `/v1/messages` | Stated detail |
| --- | --- | --- |
| Zero data retention | Eligible (restrictions apply to Covered Models) | Standard API calls for generating Claude responses. |
| HIPAA | Eligible | None |

The asymmetry matters when the terms are paraphrased. A summary such as "eligible for both" drops the Covered Models restriction from ZDR, and a summary that attaches that restriction to HIPAA adds a condition that the HIPAA status does not carry. Both statuses are also tied to the one listed endpoint, so they do not establish the terms of any other endpoint.